"Customer issuer" and "your server's issuer" are terms to keep apart when accepting Claude Managed Agents workload authorization grants, the short-lived agent JWTs that are in beta and available by request. The first is an Anthropic URL, and it identifies a customer, meaning the organization that runs the agents. The second is the URL that identifies your own OAuth authorization server. For example, a customer issuer looks like `https://identity.anthropic.com/issuers/iss_abcdefghijklmnopqrstuv`, while your server's issuer might be `https://auth.example.com`.